**Organization settings > API** is where API keys for a Claude organization are created, including an organization that manages Claude Desktop with the Enterprise Admin Console. Anthropic stores each key as a hash, not as the key itself. Alongside the hash, it stores the key's name and scopes, a hint made of the key's first and last few characters, and who created, disabled, or deleted the key and when.